**Is browser use beta or not? I keep seeing both answers.**

*I'm a Python dev about to add it and can't tell what's stable.*

Two different things are involved. The Claude API tool itself, `browser_toolset_20260801`, needs no beta header. The SDK's browser toolset class, available in Python and TypeScript, is in beta. That class is still the recommended starting point in those two languages, because the tool runner can drive it and you don't have to handle each browser call by hand. Handling the calls yourself means running them in order, returning one `tool_result` per call, and echoing `"toolset_name": "browser"` on each. The tool works with Claude Opus 4.8 and later, Sonnet 5 and later, Haiku 5.5, and Fable and Mythos models, but not in Managed Agents.